For open-ended survey responses, the synthesize-research skill in Anthropic's product-management plugin (GitHub repository anthropics/knowledge-work-plugins) says to treat them like mini interview notes. Each response is coded, meaning tagged, with themes. The frequency of each theme is counted across responses, and representative quotes are pulled for every theme. The skill also says to look for themes that appear in open-ended responses but not in structured questions, because those are things the researcher did not think to ask about.